# The life of a GitHub Enterprise configuration in the Compliance API

The Compliance API's activity feed, read with `GET /v1/compliance/activities`, keeps a trail of what admins do to GitHub Enterprise (GHE) configurations. Three activity types cover a configuration from start to finish: `ghe_configuration_created`, `ghe_configuration_updated` and `ghe_configuration_deleted`. All three name an `actor` and carry a `ghe_configuration_id`, a string that identifies the configuration. Matching on that ID lines up the records for one configuration.

**Creation.** When an admin creates a configuration, the feed returns a `GheConfigurationCreated` object. Three optional fields describe what was set up. `display_name` is the name given to the configuration, `hostname` is the hostname of the GitHub Enterprise instance, and `port` is a custom port, used if the port is not the HTTPS default. Any of the three can be absent or null.

**Change.** An admin's edit produces a `GheConfigurationUpdated` object. It is not a full snapshot. Previous/new field pairs are recorded only for settings that changed in that update, so an edit that touched only the name has no before-and-after values for the port. Secret credentials never appear in the record, which says only whether they were replaced.

**Deletion.** Removing a configuration produces a `GheConfigurationDeleted` object. Its optional `display_name` holds the name that the configuration had at the time it was deleted, which can differ from the name it was created with if an admin renamed it in between. The object can also carry `hostname` and `port`.

To fetch only these records, filter with the `activity_types[]` query parameter, which cannot be combined with `exclude_activity_types[]`.